**Giving every Claude Code session project context from the start**

For a repository that will be visited more than once, Claude Code can begin each session already knowing how the project is built, how it is structured and which conventions it follows. That knowledge sits in `CLAUDE.md`, a file that later sessions load automatically. It does not have to be drafted from scratch, since one command scans the project and writes it. The command is `/init`, and a single run early in the work is enough.